A consultant named Ingrid manages Claude resources for three clients, each with a separate AWS account. Her worry is running a plan while signed in to the wrong one.

The Anthropic Terraform provider guards against that with `aws_account_id`, the ID of the AWS account to manage. The argument is required when `platform` is `aws` (Claude Platform on AWS) or `bedrock` (Amazon Bedrock), and the provider stops if the credentials belong to another account.

Setting the value to `unchecked` skips the check. On `aws`, authenticating with an API key requires `unchecked`. Skipping has a cost on Bedrock: with `aws_account_id = "unchecked"`, the provider can't tell whether a resource belongs to another AWS account. Ingrid uses AWS credentials and writes each client's real ID, in the form `aws_account_id = "123456789012"`, so that a mismatch halts the run.